Insight Timer, according to its own listing in the Claude marketplace, is used by 32 million people worldwide. The same listing describes it as home to "the world's largest free library of meditation, sleep tracks, breathwork, music, and spiritual talks." Both the user count and the claim about the library's size are statements made in that listing.